**Light and dark Claude buttons**

The Claude button, which an MCP connector's authorization server displays so that people can sign in with their Claude account, comes in a light version and a dark version. Each one places the Claude logo before the words, such as "Continue with Claude" or "Sign in with Claude". Developers use either the light or the dark button. Signing in with Claude is in beta and is for remote connectors with a Verified listing.